**Multi-vendor LLM library in PHP: keeping Claude API spans in my trace**

*We reach Claude through a third-party PHP library that supports several model vendors, so Anthropic's PHP SDK isn't in the picture. How does my OpenTelemetry trace ID get to the API?*

It travels in the request headers, and you put it there yourself. While the span that should be the parent is active, inject its trace context into the headers that the library will send:

```php
use OpenTelemetry\API\Trace\Propagation\TraceContextPropagator;

TraceContextPropagator::getInstance()->inject($headers);
```

Here `$headers` holds the outgoing request's headers. The trace context comes from whichever span is active at that moment, so run the line inside your span. This technique covers any route to the Claude API that bypasses the Anthropic SDK, whether that is raw HTTP or another client like yours.